Manual creation, the second of two methods in the plugin-dev agent-development skill, builds a Claude Code plugin agent in seven steps:

1. Choose an agent identifier (3-50 characters, lowercase, hyphens).
2. Write a description with examples.
3. Select a model, usually `inherit`.
4. Choose a color for visual identification.
5. Define tools, if access is being restricted.
6. Write the system prompt.
7. Save the file as `agents/agent-name.md`.

The value `inherit` means that the agent uses the same model as its parent.